**Briefing: Azure MCP Server on the Claude Marketplace**

*What it is.* Azure MCP Server is a plugin listed on the Claude marketplace. Its page is claude.com/marketplace/plugins/azure-mcp-server, and the one-line summary there reads: "Provides Model Context Protocol (MCP) integration and tooling for Azure."

*The term in its name.* MCP is short for Model Context Protocol. The protocol has a specification, and the marketplace listing links the words "MCP specification" to modelcontextprotocol.io. According to the listing, Azure MCP Server implements that specification.

*How it is packaged.* The longer description opens with the phrase "All Azure MCP tools in a single server." The listing therefore presents the plugin as one server that holds the whole set of Azure MCP tools.

*What it connects.* Two parties are named: AI agents on one side and Azure services on the other. The listing gives the purpose of implementing the MCP specification as creating "a seamless connection between AI agents and Azure services." The word "seamless" is the listing's own description of that connection.

*How to add it.* The marketplace page for Azure MCP Server carries an "Add to Claude" link, which is marked as opening in a new tab.